**Getting Workspace Admin permissions in every Workspace at once**

In the Claude Console, one group of people has Workspace Admin permissions across every Workspace without a separate grant for each: those who hold the Admin role at the organization level. The permissions come to them automatically. If an organization has several Workspaces, its organization Admins are covered in all of them.